Consider an application on Claude Platform that sends the same long set of tool definitions with request after request, with the list never changing. Stability is what matters here: the definitions can be stored a single time as a cached prefix that thousands of later requests reuse at reduced cost. For a tool list that is big and unchanging, the feature to choose is prompt caching.